**Q: Easy win: drop to a smaller Claude model or turn the effort level down, then ship. Any catch?**

Possibly one: either change can make the application faster, but it might also score lower on your project's eval. Before applying it, put that change's score and time beside the current setup's, timing both in the same run on the same tasks. Do this for each change, so the smaller model and the lower effort each have their own numbers. In `/claude-api latency-optimize`, the "Allow a quality drop" option keeps faster changes that score lower, reports each one's score and time next to today's, and leaves the choice of what to apply to you. Under "No drop", a change scoring lower beyond normal noise isn't kept.